Omar, a computer science student, has an empty Markdown file open and does not know how a reusable task for a Claude Code plugin should begin. The standard plugin example in the plugin-structure skill, from the plugin-dev plugin in anthropics/claude-plugins-official, prints two command files he can imitate: `commands/lint.md` and `commands/test.md`. Both start with YAML frontmatter, a block of fields between two `---` lines, containing `name` and `description`. Markdown instructions follow the frontmatter. The lint command opens this way:

```markdown
---
name: lint
description: Run linting checks on the codebase
---

# Lint Command

Run comprehensive linting checks on the project codebase.
```

The test command has the same shape, with `name: test` and `description: Run test suite with coverage reporting`. Omar fills in those two fields first and then writes his steps below them under Markdown headings.